**An MCP server that waited for an answer nobody saw**

Sofia runs support operations and uses Claude Code cloud sessions with a ticketing tool connected over MCP (Model Context Protocol). Sometimes the tool's MCP server needed her to supply a few fields or visit a web page. She never saw those requests, and the work did not go through.

Two releases addressed this in cloud sessions. Claude Code 2.1.316 (October 31, 2026) added a form card for filling in or declining a form that an MCP server asks for, instead of the request being canceled unseen. Version 2.1.317 (November 3, 2026) added a link card for opening or declining a link that an MCP server asks the user to visit, instead of that request going unseen.

Sofia now answers in the session itself. She completes or declines the form card, and she opens or declines the link card.